**I wrote a key inventory script against the Claude Platform Admin API, and it returns keys from a workspace we archived last quarter. Did the archive fail?**

No, that is the expected result. After a Claude Platform workspace is archived, the Admin API continues to list the workspace's keys and marks them as archived. Have your script read that marking so it doesn't count every listed key as live.

Archiving deactivates the workspace without discarding its past: the historical data is kept for reporting. In the Claude Console, the action is **Archive workspace**, found in the workspace's **More actions** menu (three dots). It can't be undone, so the workspace from last quarter stays deactivated.